# Troubleshooting: an MCP server treats every non-accept elicitation response alike

**Applies to:** servers using elicitation (asking the user for input through the client) under the Model Context Protocol (MCP) specification 2026-07-28.

**Symptom.** A user who pressed Escape by accident is never asked again, while a user who clicked "No" keeps seeing the same prompt.

**Cause.** The server checks only whether the response was accepted. MCP defines three values for the response's `action` field, in form mode and URL mode alike: `"accept"`, `"decline"` and `"cancel"`. The last two mean different things.

```json
{ "action": "decline" }
```

This response is a deliberate refusal, such as a click on "Reject", "Decline" or "No".

```json
{ "action": "cancel" }
```

This one is a dismissal with no explicit choice behind it. The user may have closed the dialog, clicked outside it or pressed Escape, or the browser may have failed to load.

Looking at `content` will not separate the two cases, because both typically leave that field out. Read `action` instead.

**Fix.** Give each action its own handling:

- On `"accept"`, process the submitted data.
- On `"decline"`, respond to the explicit refusal, for example by offering alternatives.
- On `"cancel"`, treat it as a dismissal, for example by prompting again later.

**Caution if the fix adds storage.** Elicitation under the multi round-trip requests mechanism, where the client retries the original request with the user's response, does not oblige a server to keep state about users. A server that does choose to record something, such as who declined, MUST associate that state securely with the individual user, following MCP's security best practices, and MUST protect the storage against unauthorized access.